You read a channel, another admin's edit finishes, and then you send your write. The Claude Tag API (beta, Claude Enterprise only) raises no conflict for that sequence, because the other edit was already done before your write began. The outcome differs if the resource is modified or removed while your own request is still being processed: the response is then `409` with no error code. A third situation, `409` accompanied by an error code, is resolved through that code's entry in the error code list.